**Choosing a value for `thinking.block_binding.prefix_mismatch_behavior`**

`thinking.block_binding.prefix_mismatch_behavior` decides how Claude Fable 5.2 treats thinking blocks that fail the prefix check after `system`, `tools` or earlier messages were edited.

* `"error"` (default): the request gets a 400 error. Keep it in production if a mismatch can only mean a bug in your code.
* `"drop_block"`: the affected blocks are dropped and the request continues without that reasoning. It requires `thinking-binding-controls-2026-08-01` in the `anthropic-beta` header.

Use `"drop_block"` only until the edit is fixed, because dropping blocks can raise output tokens.